**`ListRootsRequest` and roots in SEP-2575**

`ListRootsRequest` is the mechanism a Model Context Protocol (MCP) server MUST use to obtain the client's roots under SEP-2575 (created 2025-06-18). It belongs to MRTR, the SEP-2322 design that embeds server-to-client interactions inline in responses. Roots were deliberately left out of the per-request `_meta` fields. Root lists can be large, and attaching them to every request would conflict with "pay as you go", the principle of adding overhead only where it is needed. SEP-2575 is a historical record; the current MCP specification is authoritative.